**Claude posted a card in our Slack thread offering to help, but my coworker says she can't see it. Is something broken?**

Nothing is broken. That card is a private suggestion from Claude Tag, which is Claude working inside Slack. Claude posts it in a thread, and exactly one person in the channel can see it, in this case you. You can recognize it by its label, "From Claude, only you can see this". The body of the card states what Claude offers to do for you, and it carries two buttons for your answer: **Yes, do it** and **No thanks**. Your coworker sees no card because the suggestion was addressed to you alone.